**Expert prompting without being an expert**

A person can benefit from skilled prompt engineering without learning it, provided someone else has already done the writing, testing and evaluation across varied scenarios. In the Model Context Protocol (MCP), that someone is the server author. The author packages the refined instructions so they behave consistently, and users simply run them. The mechanism that carries this work from author to user is the MCP server's prompts feature.